**Onboarding letter: how our Ruby service talks to Claude**

Welcome to the team. Before your first ticket, here is how the assistant endpoint works.

We use the tool runner from Anthropic's Ruby SDK, which is in beta. The runner yields Claude's messages one by one. Whenever a message asks for a tool, the runner calls that tool and passes the result back to Claude before giving us the next message, so our code contains no handling for tool results.

Tools are classes, and the runner gets instances of them:

```ruby
class CalculateSumInput < Anthropic::BaseModel
  required :a, Integer, doc: "First number"
  required :b, Integer, doc: "Second number"
end

class CalculateSum < Anthropic::BaseTool
  doc "Add two numbers together"
  input_schema CalculateSumInput

  def call(input)
    (input.a + input.b).to_s
  end
end

client = Anthropic::Client.new
runner = client.beta.messages.tool_runner(
  model: Anthropic::Model::CLAUDE_OPUS_5_6,
  max_tokens: 1024,
  tools: [CalculateSum.new],
  messages: [{role: "user", content: "What's 311 + 98?"}]
)

all_messages = runner.run_until_finished
all_messages.each { |msg| puts msg.content }
```

With more tools the array grows, as in `tools: [GetWeather.new, CalculateSum.new]`.

The variable name `all_messages` is deliberate. Ruby's `run_until_finished` hands back every message, where Python's `until_done()` gives a single final one. Our colleagues on Java have a different quirk: no shortcut exists, so they exhaust the `BetaToolRunner` and hold on to the last `BetaMessage`.

One limit matters when you write a slow tool. A `call` method cannot return a result saying that the work is still running. Letting Claude proceed during a slow tool is the job of the Messages API's async tools feature, which the runner doesn't support. An endpoint that needs it must have its loop written by hand.